**Getting status from the On-Call Kit**

Asking for status in a channel that runs Anthropic's On-Call Kit gets an answer built from open incident records and the team's chosen health signals, such as merge-queue depth or error rates. ONCALL.md provides no standing status service by default. Teams that want a standing report can opt in to an event-gated one graded sunny, partly_cloudy, overcast or stormy. Tier boundaries come from the setup Interview, and CLAUDE.md rule 15 bars the skill from inventing them. That report is the `weather` skill, listed as routine 6 in `templates/routines.md`.